**`client.init()` in the Zoom Video SDK for Web**

`client.init()` initializes the Zoom Video SDK for Web on a client created with `ZoomVideo.createClient()`. The Zoom plugin's video-sdk skill, in Anthropic's knowledge-work-plugins repository, lists three parameters. `language` is a language code such as 'en-US' or 'zh-CN'. `dependentAssets` says where the SDK's assets come from. `options` holds optional settings, and setting `webrtc: true` there enables WebRTC mode for HD.

```javascript
await client.init('en-US', 'Global', {
  patchJsMedia: true,
  // webrtc: true  // Optional: Enable WebRTC mode for HD
});
```